Hana, a freelance developer, is sizing prompts for a recipe chatbot that runs Claude Opus 5.5 through Google Cloud (Google managed). She sees `/models/` in the URL and starts typing the model ID right after it.

For Claude's Token Count API, which counts a Message's input tokens without creating it, that slot is already taken. On this platform the segment after `publishers/anthropic/models/` holds `count-tokens:rawPredict`:

```
https://aiplatform.googleapis.com/v1/projects/$ANTHROPIC_VERTEX_PROJECT_ID/locations/global/publishers/anthropic/models/count-tokens:rawPredict
```

The model she is counting for is named in the request body, in the `model` field:

```json
{
  "anthropic_version": "2026-10-21",
  "model": "claude-opus-5-5",
  "messages": [{"content": "Hello, world", "role": "user"}]
}
```

Because the URL carries no model ID, Hana keeps it as a constant in her code and treats the `model` value in the JSON as the setting. The response gives the total as `input_tokens`.